The `section` field of a control in Security posture results from Claude Platform's Compliance API names the section to which the control belongs. It has 10 values: `identity_access`, `data_privacy`, `capabilities`, `connectors_integrations`, `chats_desktop_mdm`, `cowork_admin_console`, `cowork_desktop_mdm`, `claude_code_admin_console`, `claude_code_managed_settings`, and `healthy_adoption`. The list can grow, so code should handle an unknown value as a section of its own.